Every entry point on a knitting-pattern shop says "Log in", and the owner dislikes seeing "Sign in" anywhere. Her developer worries that a Claude login control forces one fixed label. It does not. The Claude sign-in button in Claude Platform OAuth accepts any phrase from a listed set, which includes "Sign in with Claude", "Sign up with Claude", "Log in with Claude" and "Continue with Claude". The shop can keep its voice by choosing the third:

```html
<a class="claude-button" href="/auth/claude">
  <!-- inline Claude logo <svg> from Anthropic's sample -->
  Log in with Claude
</a>
```

Here `/auth/claude` is the sample's back-end route that starts the sign-in. Claude Platform OAuth is a Beta Service: it can change during the beta and might not be suitable for production use.